**Q: Just got an Admin API key for our Claude Console org. Is there a special admin client in the Python SDK, or what do I instantiate?**

Use the default client. A Console Admin API key starts with `sk-ant-admin...`; put it in the `ANTHROPIC_API_KEY` environment variable, and `anthropic.Anthropic()` reads it from there. The Claude Admin API's endpoints sit under `client.organization`. A simple first call retrieves the organization that the credential belongs to:

```python
import anthropic

client = anthropic.Anthropic()

organization = client.organization.retrieve()

print(f"id: {organization.id}")
print(f"name: {organization.name}")
```

The returned object carries the organization's `id` and `name`, so you can check which organization the key points at.